**Does Anthropic push new tokens into the sandbox for me?**

*Hi all! My agent runs sandboxed with one customer's access token from Linked billing. I was hoping rotation would just show up in there.*

Delivery is your job. In Linked billing, a beta feature of Claude Platform OAuth, your back end refreshes the customer's OAuth access token and then sends each new one over a channel that you build. The receiving end is code inside the sandbox, running as the agent's user. It writes the token into a `credentials` directory with mode `0700`. In Python, the directory setup looks like this, where `config_dir` is a `Path`:

```python
credentials_dir = config_dir / "credentials"
credentials_dir.mkdir(mode=0o700, parents=True, exist_ok=True)
```